**Programmatic tool calling with 30 services**

Programmatic tool calling lets Claude replace many tool results with a few. Take an online store that runs on 30 small programs called services, and an AI agent that checks how often each one fails. With programmatic tool calling, Claude writes a few lines of code that make the 30 calls, sort the results and keep the top 3. Claude reads only those 3. Without the feature, the agent adds each result to the next request like any other tool result, and all 30 end up in every request after that.